To describe itself and also do its work, a one-click action in the email-agent demo of anthropics/claude-agent-sdk-demos needs two pieces in its TypeScript file. The bug-forwarding example, `forward_bugs_to_engineering`, shows both. The descriptive piece is an exported constant of type `ActionTemplate` called `config`. The executable piece is an exported async function called `handler`, whose arguments are `params: Record<string, any>` and `context: ActionContext` and whose return type is `Promise<ActionResult>`. One line at the top of the file brings in the types:

```typescript
import type { ActionTemplate, ActionContext, ActionResult } from "../types";
```